Every quarter, an enablement manager surveys staff on whether they start their Claude conversations inside the team projects she set up. Few people reply, and the answers are guesses.

The Compliance API offers recorded events in place of the survey. The `claude_chat_created` activity (`ClaudeChatCreated`) records that a user created a chat:

```http
GET /v1/compliance/activities?activity_types[]=claude_chat_created
```

Each activity carries `claude_chat_id`, the tagged ID of the created conversation, for example "claude_chat_01HX...". The optional `claude_project_id`, for example "claude_proj_01HX...", is the tagged ID of the project the chat was created in, if any. Grouping by `claude_project_id` shows which projects get new chats, and the code must allow for the field being absent or null. The endpoint lists activities for the caller's parent organization, or for the organization itself when it has no parent.